**A question for the account team comes first**

"Does our organization have access to this model?" is what to ask the account team before changing any data retention setting in response to a failed Claude Mythos 5.1 call. On the Claude API, an organization without access and an organization whose configuration misses the model's 30-day retention requirement can see the same result, so enabling retention isn't automatically the fix. The shared result is a 404 `not_found_error`, and Claude Mythos 5 and Claude Mythos 5.2 behave the same way.